# FAQ: everyday behavior that changed in Claude Code 2.1.247 and 2.1.248

**Why did shift+enter stop dispatching in agent view?**
Version 2.1.248 (August 27, 2026) made shift+enter insert a newline in the agent view dispatch input, the same as in the prompt. To dispatch and attach, the key became ctrl+enter.

**Another session messaged me, but I see only one line. Where is the rest?**
Press Ctrl+O. Version 2.1.247 (August 26, 2026) collapsed cross-session peer messages by default into a preview that read `Message from @<sender>: <first line>`, and Ctrl+O expanded the full body.

**Does Claude send feedback reports by itself?**
The `SendFeedback` tool, added in 2.1.247, let Claude draft a report when something went wrong in a session. Reviewing and sending were left to you, from `/feedback`. The `feedbackDrafts` setting switches the drafts off.

**Can I run `/loop` without a prompt on Vertex?**
Yes, as of 2.1.248. That release made the no-prompt autonomous default and the self-paced dynamic mode of `/loop` always available, with Bedrock, Vertex and Foundry included.

**My Sonnet 5 session passed 934K tokens without auto-compacting. Is something broken?**
Not if the session is on the 1M window. In 2.1.247, the default auto-compact window for Sonnet 5 became its full 1M context, which moved auto-compaction for those sessions to about 967K tokens from about 934K.

Run `claude --version` to see which release is installed.